The MCP Server Card Working Group lists cross-ecosystem coordination among its in-scope duties. It is to deliver a recommendation to the AI Card effort, an external project at github.com/Agent-Card/ai-card, on how that effort should interact with MCP Server Cards. The group's charter, dated 2026-03-26, also describes an ongoing discussion with the effort about whether and how an AI Catalog can link directly to an MCP Server Card.